**`plugin hooks could not be loaded, so PreModelSwitch hooks could not be checked` (Claude Code before v2.1.260)**

Before v2.1.260, Claude Code's managed-plugin refusal of a model switch read `plugin hooks could not be loaded, so PreModelSwitch hooks could not be checked; see the debug log`. PreModelSwitch hooks are the hooks that approve or refuse model changes. Those versions retried the plugin load once and then refused later switches in the session, even when the organization managed no plugins. Restarting the session on such a version runs the plugin load again.